A customer success manager at a meeting-notes company learns that a large account is no longer linked. She asks engineering whether the client walked away or the company's own cleanup script cut them off.

In linked billing, part of the Claude Platform OAuth beta, `GET /v1/user_profiles/{id}` answers this for a profile whose `connection_status.type` is `disconnected`. The field `last_revoked_at` gives the time the last connection ended, and `last_revoked_reason.type` gives the cause.

A reason of `revoked_by_admin` means someone in the client's organization with the Admin or Billing role unlinked the app. With `revoked_by_app_owner`, the meeting-notes company's own organization or back end did the unlinking, which is what the script would produce. These two reasons are examples, so engineering's code should cope with other values as well.